**Q: Some people just seem naturally good with AI, and I'm not one of them. I freeze every time I have to type something into Claude. Is this fixable?**

It is. According to Claude 101, the Claude Academy course from Anthropic's education team, collaborating with Claude to do your best work is something you can learn. That holds whether you're new to AI or already use it.

As for freezing, the course points out that Claude's empty box is easier to fill when you know what you want to do. Decide first what you want Claude's help with, such as sorting your inbox or planning a move, and then type. The Orientation lesson of Claude 101 makes setting a goal for what you want to do with Claude one of its two aims.